**Q: I never told the lead-triage skill what kind of customer I'm after. What is it comparing my HubSpot leads to when it scores company fit?**

It uses a default. The lead-triage skill, part of Anthropic's Small Business plugin in the GitHub repository anthropics/knowledge-work-plugins, scores company fit from 0 to 25 by comparing each HubSpot lead with an ideal customer profile, or ICP. When the business owner hasn't stated an ICP, the skill assumes any industry and a company size of 1–50 employees. Company fit is one of four dimensions in the skill's scoring model, whose composite score runs from 0 to 100.